`permissions.blockReadsOutsideWorkingDirectories`, the Claude Code setting (v2.1.257 or later) that makes Claude's file tools refuse reads outside the working directories, is lifted in two steps. First remove the key from every settings file that sets it. Then restart each running session. Writing `false` in one file doesn't lift the block while another file still sets `true`.